Stefan added a lookup to his CRM agent, yet every search returns complete schemas for each match and fills the conversation again. He asks what the first step should really send back.

In Model Context Protocol (MCP) progressive discovery, that first step is the catalog layer. The host exposes a small set of meta-tools for searching available capabilities. One is `search_tools`, which accepts a natural-language query and returns concise matches: tool names and one-line descriptions only.

```typescript
search_tools({ query: "update salesforce record" })

→ [
    { name: "salesforce_updateRecord", description: "Update fields on a Salesforce object" },
    { name: "salesforce_upsertRecord", description: "Insert or update based on external ID" }
  ]
```

Stefan should trim these results to `name` and `description`. The full schema arrives in the next layer, inspect, where the model fetches it for the one candidate it has identified.